Four files mark a finished compliance review of a prospect intake in Anthropic's Claude for Financial Advisors plugin. Two are analyses: `prospect-summary-compliance-analysis.md` and `what-to-expect-compliance-analysis.md`. Two are redrafts: `prospect-summary-compliance-redraft.md` and `what-to-expect-compliance-redraft.md`. Each pair covers the two prospect-facing documents, the Prospect Summary and the What-to-Expect Memo. While any of the four is absent, the intake counts as incomplete, and a redraft is required even when the review found nothing to change. The prospect-intake skill sets this rule, and /compliance is what writes the files.